**I'm the admin for our Claude account, and leadership wants Claude Cowork rolled out to the whole company. What did Anthropic add in April 2026 to help with that?**

Anthropic introduced a set of organization controls on April 9, 2026, meant to help teams deploy Claude Cowork company-wide. The announcement led with four of them. Role-based access controls arrived for the Enterprise plan. Group spend limits let admins budget by team. OpenTelemetry observability was expanded to cover more of what Cowork does. Usage analytics gave admins a way to see Claude Cowork adoption. Anthropic released these controls on the day that it made Cowork generally available on all paid plans.